**Our Claude integration is full of retry loops and fallback code for malformed responses. Am I right that structured outputs is supposed to make a lot of that unnecessary?**

That is what Anthropic claims. Structured outputs is the Claude Developer Platform feature that makes API responses match a developer's JSON schemas or tool definitions. In its November 14, 2025 announcement, covering Claude Sonnet 4.5 and Opus 4.1, Anthropic described the end result in three parts: reliable output, reduced retries, and a simplified codebase that no longer needs failover logic or complex error handling. On retries, Anthropic's word was "reduced," so the claim is that there are fewer of them.